**`toStandardJsonSchema` with Valibot and the Anthropic TypeScript SDK**

`toStandardJsonSchema`, from the `@valibot/to-json-schema` package, wraps a Valibot schema before it is used for Claude's structured outputs. The wrapped schema goes to `betaStandardSchemaOutputFormat`, whose result is set as `output_config.format` in `client.beta.messages.parse()`. This route is currently beta. The parsed value is available on `message.parsed_output`.

```ts
import { betaStandardSchemaOutputFormat } from '@anthropic-ai/sdk/helpers/beta/standard-schema';
import Anthropic from '@anthropic-ai/sdk';
import * as v from 'valibot';
import { toStandardJsonSchema } from '@valibot/to-json-schema';

const client = new Anthropic();

const NumbersResponse = toStandardJsonSchema(v.object({ primes: v.array(v.number()) }));

const message = await client.beta.messages.parse({
  model: 'claude-sonnet-5-6',
  max_tokens: 1024,
  messages: [{ role: 'user', content: 'What are the first 3 prime numbers?' }],
  output_config: { format: betaStandardSchemaOutputFormat(NumbersResponse) },
});

console.log(message.parsed_output?.primes); // [2, 3, 5]
```